**Q: Server sent my MCP client a `sampling/createMessage` out of nowhere, nothing in flight on my side. Ignore it? Fulfil it?**

Answer with an error. According to SEP-2260 (Model Context Protocol, created 2026-02-16, Final), a client that receives a server-to-client request with no associated outbound request SHOULD respond with `-32602`, the Invalid Params error. The server is out of line here: `sampling/createMessage`, `elicitation/create` and `roots/list` MUST be associated with an originating client request such as `tools/call`, `resources/read` or `prompts/get`. The association requirement doesn't cover `ping`, a liveness check that either party may send at any time on an established session. Since the SEP is a historical record, confirm the behavior in the current MCP specification.